**Q: I've run product roadmaps for years, and everyone has a long list of AI ideas. How did Campfire decide which accounting work to tackle first, and why wasn't ordinary automation enough?**

A: According to Anthropic's case study on Campfire, traditional accounting software had reached its limits with rule-based automation, which left accounting teams bogged down by manual tasks. Campfire, which builds accounting software for high-growth tech companies and uses Claude in it, prioritized its AI projects using two signals: usage data and the time spent in its software. The point of that ranking was to maximize customer impact. Its goal was faster monthly closes for customers, on the condition that accuracy and auditability were maintained.